**Get Spend Limit Increase Request (Claude API)**

Get Spend Limit Increase Request is an endpoint among the Claude API's organization routes. It retrieves one spend limit increase request and returns it as a `SpendLimitIncreaseRequest` object. The call uses the HTTP method GET, and the ID of the wanted request forms the last segment of the path:

```
GET /v1/organizations/spend_limit_increase_requests/{spend_limit_increase_request_id}
```

Each call addresses a single request, the one whose ID replaces the placeholder in braces.